**What is Taktile?**

A new analyst at a small lending firm hears that loan approvals are partly automated and that the team's tool can be connected to Claude. She wants to know what kind of product it is before her first planning meeting.

The tool is Taktile. Its listing in the Claude marketplace on claude.com describes it as "the AI decision platform for financial services." According to that listing, four kinds of teams use it: credit, fraud, onboarding and compliance. They use Taktile to build, run and monitor automated decisions, and the logic behind those decisions can include AI models and Taktile Agents, which are the platform's own agents.

Her lending team falls under credit in Taktile's description, so the approvals she heard about are automated decisions of the kind the listing says the platform builds, runs and monitors.